Every week, a construction project coordinator clicks through a maze of team sites to find the equipment tracker, then copies its rows into a summary by hand. She would rather ask a question and get the rows back.

Claude Desktop can do this lookup through the local Microsoft 365 connector, which includes read tools for SharePoint and OneDrive. `sharepoint_search` and `sharepoint_folder_search` search SharePoint and OneDrive. `sharepoint_find_site` finds a SharePoint site, and it requires Claude Desktop 19.39161.0 or later. `sharepoint_get_lists` and `sharepoint_get_list_items` find the lists and the pages library of a site and read a list's items, which covers her tracker.

The standard set of read scopes (Microsoft Graph permissions), requested when the connector's entry has no `scope` field, includes `Files.Read.All` and `Sites.Read.All`. These cover the files and site content that the signed-in user can access.